# Prompt review: a vague request for a fillable PDF

A colleague drafted this prompt for Claude, hoping for an interactive PDF form that attendees complete in their PDF reader:

> Make me a registration form for our conference.

**The sections are missing.** A stronger prompt lists each one, for example Attendee Information, Registration Details, Session Interests and Communication Preferences.

**Nothing is marked required or optional.** The revision could read: "Full name, email (required fields), company/organization and job title (optional)."

**No input types are named.** Ticket types can be requested as a dropdown with prices, such as Single Day Pass ($349) and Student Pass ($99). Dietary preferences can be requested as checkboxes: Vegetarian, Vegan, Gluten-Free, Other.

**The look is unspecified.** The prompt should ask for a professional color scheme and a branded header with the event details, and it should supply the contact info.

**Settings.** The advice is to start with the default model and then adjust the effort level, found in the model menu next to the send button. A lower level returns faster answers for simple forms, and a higher level suits complex layouts or unique design elements. Raising it is an optional way to give Claude more thinking time for a higher-quality file. Turning on thinking serves the same purpose, provided the selected model offers that toggle.

**Reuse.** The colleague also needs a post-event feedback survey. Claude designs those too, along with client intake forms and application forms.